Regex tool search is available in the Claude Messages API under two type strings, one with a date suffix (`tool_search_tool_regex_20251119`) and one without (`tool_search_tool_regex`). Either goes in the `type` field of a `tools` entry, which can optionally add `defer_loading`, `strict`, `allowed_callers` or `cache_control`. The date never appears in `name`: calls from the model and `tool_use` blocks identify the tool as `tool_search_tool_regex`.

```json
{
  "type": "tool_search_tool_regex",
  "name": "tool_search_tool_regex",
  "allowed_callers": ["direct"]
}
```